Six months for regulatory and statutory material, twelve months for procedural and stylistic material: these are the default periods for which an author's check of a skill's bundled references counts as valid in legal-builder-hub, a plugin in Anthropic's claude-for-legal repository. The period is set in the `freshness_window` field of `SKILL.md`. Users who want to repeat the check themselves can open the URLs the author consulted, which go in a companion field called `verified_against`.

```yaml
freshness_window: 12 months
freshness_category: procedural
```